If you'd like review of a plugin to start before its code is public, you can leave the GitHub repository private for the early steps. Anthropic's directory accepts validation and submission through the developer portal in that condition and scans the private code. Two actions remain unavailable until the repository is made public: publishing and relisting. This route is known as submitting from a private repository.